**The 8 C++/CLI wrapper patterns linked from the Zoom plugin's video-sdk/windows skill**

The `video-sdk/windows` skill of the partner-built Zoom plugin (anthropics/knowledge-work-plugins) points to a guide of 8 C++/CLI patterns for native-to-.NET interop, presented as applicable to wrapping any native library:

1. Basic wrapper structure: project setup and class layout.
2. Opaque `void*` pointers, which hide native types.
3. `gcroot` callbacks for native-to-managed events.
4. Destructor and finalizer (`IDisposable`) cleanup.
5. String conversion between `String^` and `wstring`/`string`.
6. Array and buffer conversion with `pin_ptr` and `Marshal::Copy`.
7. Thread marshaling to the UI thread.
8. `LockBits` for fast image conversion.